A wait should never look like work, so problem gaps in a step waterfall are hatched in the problem hue and never drawn solid. Only the main chain yields gaps, each running from the end of one step to the start of the next under the same parent; parallel steps appear as rows without creating any. The largest gap in the range, and any gap of at least 5% of it, is labelled. The caption gives the range, the largest main-chain gap and what was being waited on. These rules govern zooms in the time chart of Anthropic's claude-tag-oncall plugin.